### Starting a new session on an archived environment

*I know archiving a Claude Managed Agents session is final. Environments and agents are just configuration, though, so I figured those could still be pointed at after archiving. True?*

They can't. Once an agent or an environment is archived, new Managed Agents sessions cannot reference it. The archive is also permanent for these resources, exactly as it is for a session, so you cannot restore the agent or environment when you find you still need it. Before archiving either one, check whether any job, script or teammate still creates sessions against it. If something does, keep the resource unarchived until nothing depends on it for new sessions.